**Hosting tools inside the Python application itself**

To serve `@tool`-decorated functions from an MCP server that lives in the same process as the application, Python Agent SDK code calls `create_sdk_mcp_server()`. The server needs a unique `name`; leaving out `version` gives `"1.0.0"`, and leaving out `tools` gives `None`. What comes back, an `McpSdkServerConfig`, is the value that belongs in the `mcp_servers` option of `ClaudeAgentOptions`.

```python
from claude_agent_sdk import tool, create_sdk_mcp_server, ClaudeAgentOptions


@tool("add", "Add two numbers", {"a": float, "b": float})
async def add(args):
    return {"content": [{"type": "text", "text": f"Sum: {args['a'] + args['b']}"}]}


server = create_sdk_mcp_server(name="calculator", tools=[add])
options = ClaudeAgentOptions(mcp_servers={"calc": server})
```